A winning setup for a Claude API workload often bundles several latency changes, and the total gain alone does not reveal which change contributed how much. To get each one's share, every change that was kept is taken out a single time and the effect is measured on the eval. This remove-each-once step is stage six of the seven stages in a measured latency search.